`allowed_hosts` is an optional body parameter of the Claude API's beta Update Bundle Credential endpoint. It lists the hosts to which Claude Tag sends a Bundle credential, the secret a Bundle holds for an outside service. The value is the whole list, with 1 to 100 entries. Each entry is either a hostname or `*.` followed by a domain. If the new list lets the credential match requests that it did not match before, the request must include the secret.

```json
{
  "allowed_hosts": ["api.example.com"]
}
```